**Q: What does the custodian feed into a rebalance review?**

In the `portfolio-rebalance-review` skill of Anthropic's Claude for Financial Advisors plugin, the "routed system" is the one chosen to supply a household's data for the review. When that system is the custodian, its positions give the holdings, each with quantity and market value. Its tax lots give per-lot cost, holding period and unrealized gain or loss, which the review uses for the split between short-term and long-term. Each account's registration type also comes from the custodian and indicates whether the account is taxable or tax-advantaged.